**Q: What does "scope" mean in the Claude Tag admin settings, and how do I reach the settings for just one channel?**

A scope is the level at which a setting applies: a channel, a workspace, or the whole organization. Most settings on the Claude Tag admin page at `claude.ai/admin-settings/claude-tag` work per scope.

To reach one, open the Channels tab under Claude's access, where each scope has its own page. Pick the page for the channel you want. Not everything is scoped this way; the Personal connectors settings, for example, apply to the whole organization. Most controls need the Owner role or, on the Enterprise plan, the Claude Tag Admin permission.